For an interactive fiction site, a developer wants a "watch it again" button that replays a story chapter fragment by fragment, as readers first saw it. The plan is to pull the fragments from the stored record of the Claude Managed Agents session, yet the list call returns none.

The fragments belong to live previews, which a stream connection requests through `event_deltas[]`. Their two event types are `event_start`, which announces an upcoming event, and `event_delta`, which carries incremental text. Neither is ever persisted. They exist only on the live SSE (Server-Sent Events) stream and never appear in `GET /v1/sessions/{id}/events` or in any thread's event history.

The authoritative record of the chapter is the buffered `agent.message`, emitted after the model request finishes. A replay feature built from history has to work from that complete message.